The artifact activity response in the Claude platform's organization Analytics API, made up of `AnalyticsArtifactActivity` objects, is the full set of non-empty buckets. It is not a ranked or paginated list. The reason is that artifacts form a small finite cube: the canonical MIME type, which has 8 values including `other`, is crossed with shared versus private, and that yields only a limited number of possible buckets.